A museum's programs assistant learns that one presenter at an online lecture series has dropped out, a replacement has agreed, and a third person's entry needs correcting. The museum's web developer wants to make all three changes through the Zoom Events API. Its Speakers tag, listed in the partner-built Zoom plugin for Claude, has five operations on two paths.

On `/zoom_events/events/{eventId}/speakers`, GET lists the event's speakers (`getSpeakers`) and POST creates one (`createSpeaker`). On `/zoom_events/events/{eventId}/speakers/{speakerId}`, GET fetches a single speaker (`getSpeaker`), PATCH updates one (`updateSpeaker`) and DELETE removes one (`deleteSpeaker`).

The developer sends DELETE with the departing presenter's speaker ID, POST for the replacement, and PATCH with the third person's speaker ID for the correction.